`CancelledNotification` is the Model Context Protocol (MCP) message for cancelling a request in version 2026-07-28. It has three required properties: `jsonrpc` set to `"2.0"`, `method` set to `"notifications/cancelled"`, and `params` of type `CancelledNotificationParams`. Within `params`, `requestId` identifies the request to cancel, and `reason` is an optional explanatory string.

```json
{
  "jsonrpc": "2.0",
  "method": "notifications/cancelled",
  "params": {
    "requestId": "123",
    "reason": "User requested cancellation"
  }
}
```